**A lookup table that infers too much from "stable"**

For an internal developer wiki, an engineer at a stock photo marketplace generates a cheat sheet of Claude Platform features. To save typing, the script marks everything with a stable status as eligible for zero data retention (ZDR). One row covers the packaged captioning instructions that the marketplace uses with `claude-opus-4-6`.

That row comes out wrong. The captioning package is an Agent Skill, a modular bundle of instructions, metadata and optional resources. Agent Skills have a stable status, yet they are not eligible for ZDR. Skill data is retained according to standard policy.

Status and ZDR eligibility are separate properties, so the script should record them in separate fields rather than derive one from the other. The corrected entry for Agent Skills reads: status stable, ZDR not eligible, data retained under standard policy.